An integration test at a meal-kit company asserts that removing an instruction folder fails while the folder still has revisions. It passed for months and went red when the Go service moved to the non-preview calls for Claude.

The test encoded beta behavior of the Skills API, which manages Agent Skills. With `skills-2025-10-02`, deleting a Skill returned a 400 error while any version existed. Without the header, one `DELETE /v1/skills/{skill_id}` call deletes the Skill and all of its versions. After migrating, that is true through `client.Skills` in Go and equally through `client.Beta.Skills`, so returning to the beta namespace on Go SDK 1.68.0 or later does not bring the refusal back.

If the company wants that protection, it has to add its own check before the delete call, and the test should exercise that check.